**Six skills and four commands for Claude Code**

Six skills and four commands make up the Claude Code plugin that ships with anthropics/commerce-agents, the GitHub repository containing a reference shopping agent and merchant agent. Following the pointer in `.claude-plugin/marketplace.json` leads to the directory `plugins/commerce-builder/`, where that plugin is stored. The plugin's name, as the directory shows, is commerce-builder.